Dev is renovating an old house and also drafting a novel, each in its own Claude project, alongside a third for his household budget. He is glad to have the renovation and budget projects exchange questions, but he sees no reason for the novel to take part and wants it left out.

Claude handles this one project at a time. Messaging between projects is a beta feature, announced in Anthropic's Claude changelog on December 22, 2026, that lets one project message a user's other projects. A user can turn off messaging for a project in that project's settings. Dev opens the settings of the novel project and turns messaging off there. The feature is in beta on Pro, Max, and Ultra plans in the Claude apps, and Anthropic says it may change during the beta.